A city transit agency posts service alerts, and its web developer wants Claude to rewrite the dispatchers' shorthand into sentences that riders can follow. The IT office gives her one API key and mentions that it covers the entire organization. She asks whether that changes how she calls the Claude API over raw HTTP.

It adds one header. When a key is scoped to the whole organization, the Claude API requires `anthropic-workspace-id`, whose value is a workspace ID that starts with `wrkspc_`. It travels alongside the three headers that every request needs:

```bash
curl https://api.anthropic.com/v1/messages \
  -H "Content-Type: application/json" \
  -H "x-api-key: $ANTHROPIC_API_KEY" \
  -H "anthropic-version: 2026-10-21" \
  -H "anthropic-workspace-id: wrkspc_..." \
  -d '{
    "model": "claude-opus-5-6",
    "max_tokens": 16000,
    "messages": [{"role": "user", "content": "Rewrite for riders: RT 14 NB DETOUR VIA OAK"}]
  }'
```

She replaces `wrkspc_...` with her real workspace ID. There is one exception to remember: Admin API requests refuse `anthropic-workspace-id`, so the header stays off those calls even with an organization-wide key.